A freelance engineer named Tomás has a short contract to add video calls to a fitness studio's React Native app using the Zoom Video SDK. He cannot wire up every possible notification from the call at once, so he needs to know which ones to cover first.

The Zoom plugin, a partner-built Claude plugin in Anthropic's knowledge-work-plugins repository, includes an event handling example for the React Native Video SDK that names four prioritized groups:

- session join/leave and error events
- user, video, audio and share status changes
- chat and command channel events
- recording and transcription status events

Tomás can use these four groups as his checklist. The same example advises sending all of them through one centralized state handler, so each group he adds feeds into the same place rather than into separate screens.